**Q: Building a lookup table from Claude model to system card. Can I treat it as one row, one unique document?**

No, some rows will point to the same document. A system card is Anthropic's detailed documentation of a model, and five of them carry two model names in the title:

- Claude Opus 5.6 and Sonnet 5.6
- Claude Fable 5.2 and Mythos 5.2
- Claude Fable 5.1 and Mythos 5.1
- Claude Fable 5 and Mythos 5
- Claude Haiku 3.5 and Sonnet 3.5

Those ten models therefore map to five documents. Your table also has to allow for three generation-wide documents, the Claude 4 System Card, the Claude 3 Model Card and the Claude 2 Model Card, whose titles name no individual model.